**Reading and editing knowledge articles in Zoom Virtual Agent**

Fetching a single knowledge management article uses the granular OAuth scope `zva:read:km_article`, whereas fetching the list uses `zva:read:list_km_articles`. Creating an article takes `zva:write:km_article`, editing takes `zva:update:km_article`, and removal takes `zva:delete:km_article`. An `:admin` variant exists alongside all five. They correspond to the Zoom Virtual Agent endpoints Get article, Get articles, Create article, Update article and Delete article, as tabulated by the Zoom plugin's oauth skill in anthropics/knowledge-work-plugins.